**Q: How can I tell which of our tools Claude can see before I ask it for something in Slack?**

Ask it directly. With Claude Tag (Team and Enterprise plans), Claude's reach begins with the Slack channel you're writing in, since access can be configured for all of Slack, one workspace, or a single channel. The quickest check is to post this in the channel where you plan to work:

```
@Claude what can you access from this channel?
```

Because access starts from the channel, run the question again in a different channel instead of assuming the answer carries over.